**Onboarding memo: where plugin administration data comes from**

Welcome to the team. You will be automating plugin access for our Claude Enterprise organization through the Plugins API, and four things are worth knowing before your first script.

**Ask the primary owner for your credential.** Plugins API endpoints require an Enterprise Admin API key, and the organization's primary owner is the person who creates a scoped one. State which scopes you need: `GET` endpoints accept `read:plugins`, while `POST` and `DELETE` endpoints accept `write:plugins`. A few endpoints accept other scopes as well.

**Look up groups outside the Plugins API.** An installation setting says who can use an organization-owned plugin, and it applies either to the whole organization or to one group. Groups are identified by IDs that start with `rbac_group_`. Those IDs are supplied by the user management group endpoints, so fetch them there before you write a group-level setting.

**Match the question to the API.** Two requests that sound alike go to different places:

- "Who changed access to this plugin?" is a question about events. The Plugins API emits events such as `plugin_installation_preference_updated`, and you query them on the Compliance API Activity Feed. Writes from your key appear as an `api_actor` carrying its `apikey_` ID.
- "Which plugins and skills do members use, and how often?" is a usage question. The Analytics APIs provide that reporting for Claude Enterprise.

**Know what survives an encryption key outage.** If an organization uses a customer-managed encryption key and that key becomes unavailable, uploads, archive downloads, and served-version changes return `400`. Installation settings are unaffected, so your access scripts can keep running while the publishing pipeline waits for the key.